A maximum length of 2048 applies to the string that identifies which External Key the Claude API should fetch. That string goes in the URL path, where it fills the parameter `external_key_id` in `GET /v1/organizations/external_keys/{external_key_id}`, and the path has no other parameter. A version header can accompany the request but is not required: `anthropic-version` is defined as an optional string for this endpoint, which is called Get External Key.